**The browser toolset without a URL policy**

A URL policy is the function that the beta browser toolset in the Python and TypeScript SDKs calls to approve or refuse a `navigate` URL. When you leave it out, the SDK checks no URL at all. The Claude API doesn't fill the gap, because it doesn't filter the URLs that Claude opens. To have `navigate` URLs checked by the SDK, pass the function as `url_policy` in Python or `urlPolicy` in TypeScript.